**Precise control over what enters the context window with MCP**

To control exactly what reaches a model's context window, a Model Context Protocol (MCP) host can split the work three ways. The model writes code and reads nothing but what comes back from running it, usually `console.log` statements or a final return value. That code executes in a sandbox that is isolated, cannot reach the network directly, and talks to the outside only via generated function stubs. Each stub call goes to the host, which forwards it to the right MCP server and returns the result to the sandbox. This model, sandbox and host design is programmatic tool calling, or code mode.